Priya leads operations for an online ticketing company. Each morning she opens five dashboards in separate tabs, then scrolls through a Slack channel full of overnight alerts to work out which ones matter. She wants a short summary instead of the tab ritual.

Claude Tag fits this job. It can watch monitoring dashboards and alert channels in Slack for operations and on-call teams, and it works in two ways: checking dashboards on a schedule, or investigating alerts as they arrive. The team sees one line per issue.

Priya's channel needs a Monitoring connection, such as Datadog, Sentry or PagerDuty. With that in place, she pastes a message mentioning `@Claude` in the channel that receives the alerts, describing the check or investigation she wants. Claude posts its progress and findings in that thread.